Immediate action is the response to a trial that is about to expire, because the account is close to its decision point. A trial that has just begun also gets priority, since the account is actively evaluating and timing matters. Support tickets are treated differently: they may indicate friction, so the step is to look for patterns in them. All three interpretations belong to signals-guide.md, the guide to signal types in the Common Room plugin's account-research skill.